Contribution data in Claude Code's contribution metrics is calculated by matching Claude Code session activity with GitHub commits and pull requests (PRs). Anthropic, which introduced the feature on January 29, 2026, says it performs this calculation conservatively. Code is counted as assisted only where Anthropic has high confidence that Claude Code was involved in it.